Code w/ Claude SF 2026, Anthropic's San Francisco developer conference, had its keynote and breakout session recordings posted on YouTube. The talks went behind the scenes of building Claude with Anthropic teams. They also covered how customers such as Asana, Cursor, GitHub, Replit, and Vercel are designing production-ready agents.